`mcpb pack` is the command that produces an MCPB bundle, the zip archive holding a local MCP server together with its runtime. According to the build-mcpb skill in the mcp-server-dev plugin (GitHub repository anthropics/claude-plugins-official), it does two jobs: it zips the server's directory, and it validates `manifest.json` against the schema. Both the Node and Python pipelines in the skill finish with it.

```bash
npx @anthropic-ai/mcpb pack
```